The MCP gateway and the agent runtime are two components of the production-ready agent stack in Anthropic's article "Don't let infrastructure slow down your agent build." The gateway gives the agent one governed way to reach systems, and it decides whether a given call goes to a frozen copy of data or to production. The runtime runs the agent at scale, and does so the same way in evals and in production.